Having built tool handlers before, a developer of a wedding venue finder starts drafting a function to receive Claude's queries, call a search engine and send results back. Halfway through, they wonder which engine to connect.

None is needed with Claude's web search tool, because the API runs the searches. Once the tool is in a Messages API request, three things happen:

1. Claude determines from the prompt when to search.
2. The API performs the search and gives Claude the results. This can repeat several times within a single request.
3. Claude finishes its turn with a final response that cites its sources.

In Python with `claude-opus-5-6`:

```python
client = anthropic.Anthropic()

response = client.messages.create(
    model="claude-opus-5-6",
    max_tokens=4096,
    messages=[{"role": "user", "content": "Look up barn venues near Asheville that opened this year."}],
    tools=[{"type": "web_search_20250305", "name": "web_search"}],
)
print(response)
```